A pet-adoption site uses Claude to match applicants with animals, and its developer wants to switch the app to a different model without the matches getting worse. She has a fixed test set with a match-quality score.

The `/claude-api hillclimb` workflow covers this. It runs an eval, reads the failures, changes something in the app and runs the eval again, and it supports four goals:

- Raise the headline metric, meaning the eval's main score.
- Cut cost per request, holding the headline metric within noise of the baseline.
- Cut latency, with the same hold on the headline metric.
- Move to another model and recover the headline metric on it.

Her case is the fourth, with match quality as the metric to recover. Raising the metric would be the recommended choice if her eval were new and the score had obvious room to improve.